`project_collaborator` is the resource name in four Zoom Whiteboard scopes listed in granular-scopes.md, the granular OAuth scopes reference of the partner-built Zoom plugin in Anthropic's knowledge-work-plugins repository:

- `whiteboard:write:project_collaborator`: share a project to new users
- `whiteboard:read:project_collaborator`: get collaborators of a project
- `whiteboard:update:project_collaborator`: update project collaborators
- `whiteboard:delete:project_collaborator`: remove the collaborator from a project

The reference pairs each with an `:admin` version, such as `whiteboard:read:project_collaborator:admin`.